A reason code tells you the purpose when Anthropic preserves specific records under its own encryption rather than under your customer-managed encryption key (CMEK). No instance of preservation goes without one, since each instance produces a matching event that carries the code. To see these events, look in the Compliance API Activity Feed.